**What Managed Agents agents gained in the TypeScript AWS package on 2026-10-14**

Agents in Managed Agents gained an API addition for execution identity when Anthropic released version 0.8.0 of its TypeScript AWS SDK package on 2026-10-14. Projects on 0.7.0 or an earlier version of the package in the `anthropic-sdk-typescript` repository predate it. The name of the addition, written in snake case with an underscore, is `execution_identity`.